**One release-note line that affects what a sandbox can reach**

Lena, a security engineer, is skimming the release notes of a newer Agent Sandbox controller and has time to study only what could alter her agents' network access. Her company runs self-hosted Claude Managed Agents sandboxes on Kubernetes, where that controller creates the sandbox pods.

The item to look for is the network policy that the controller manages. The Helm chart `cma-sandboxes` turns that policy off and ships a policy of its own, and the arrangement relies on the controller honouring this value:

```yaml
networkPolicyManagement: Unmanaged
```

A controller release that stops honouring `networkPolicyManagement: Unmanaged` changes what a sandbox can reach. Lena therefore searches the notes for changes to the managed network policy before approving the version. She also asks that a cluster serving no sessions is upgraded first, with `preflight` and one session run there.